By default, Claude in a Team organization's unified chat and Cowork experience can neither send a file to a connected app nor save one from it. An owner who wants either ability goes to Organization settings > Connectors and turns on the matching beta setting: File uploads to connectors for sending, File downloads from connectors for saving. That page also holds the rules that block a connector or require approval. Anthropic applies those to each connector call from outside the cloud environment, and they are the Blocked and Always ask connector policies.